Claude Code 2.1.223 added a warning about restricted subagent models. It appears when the subagent model that was requested is restricted and the parent model runs instead. The warning covers model requests from four places: workflow agents, forked skills, slash commands, and resumed background agents.